**`axios.isAxiosError` and `z.ZodError` in the mcp-builder checklist**

`axios.isAxiosError` and `z.ZodError` are the two examples of type guards named in the quality checklist of the Node/TypeScript MCP Server Implementation Guide, a file in Anthropic's mcp-builder skill. A type guard is a check that establishes a value's type. The checklist says error handling in a Model Context Protocol (MCP) server should use proper type guards. The `z` prefix is Zod, the library the guide uses for runtime input validation, imported like this:

```typescript
import { z } from "zod";
```

The guide covers v1 of `@modelcontextprotocol/sdk` and is for projects that already depend on it.